**Q: Do my coworkers need to add the Claude Science plugin before they can explore the protein structures in a chat I share?**

No, provided your organization makes the **Claude Science** plugin available to them. On Team and Enterprise plans, people in your organization can open a shared Claude Science chat and explore its figures, tables, protein structures and other results in interactive viewers without adding the plugin themselves. On those plans, interactive viewers also need **Artifacts** turned on. If your coworkers don't see the viewers, an Owner can check **Organization settings > Artifacts**.